A web editor at a regional museum spends most of her week in the content system behind the museum's site, and she already uses Claude to draft exhibition text. She wonders whether Claude can also work with the content itself, where it is stored. Her system is Adobe Experience Manager, usually shortened to AEM, and the Claude marketplace has a plugin for it. The plugin is listed under the name Adobe Experience Manager with the line "Manage your Adobe Experience Manager content." The listing page, at claude.com/marketplace/plugins/adobe-experience-manager, offers an "Add to Claude" link, which opens in a new tab. According to the listing, the plugin covers pages, content fragments and assets in AEM, and the user works by describing what is needed.